An engineer at Anthropic has been invited to join the board of a local nonprofit and needs to know whether that's allowed. As described in December 2025, employees who want to consult or join a nonprofit board fill out the legal team's Outside Business Activity Request Form, giving their department, manager and a description of the proposed activity. Claude analyzes the submission against the conflict-of-interest (COI) policy framework and asks for more information if it needs to. It then sends a recommendation to lawyers via Slack for approval, so a lawyer makes the decision. Mark Pike, Associate General Counsel, explains that lawyers previously had to interview employees with a bit of back-and-forth to figure out the details and possible conflicts.